An identity administrator at a shipping insurer receives a ticket: register an app so that Claude Desktop users can sign in through the company's provider. He wonders which kind of registration to create and which value to hand back.

The sign-in is for a bootstrap server, an HTTPS endpoint the insurer hosts that returns each user's Claude Desktop configuration. The provider is described in the `bootstrapOidc` object, available since version 1.10628.0. Its `clientId` field is a required string holding the OAuth client ID of the desktop app registration at the identity provider. He registers the app as a public client using PKCE and returns its client ID.

```json
{"clientId":"YOUR_CLIENT_ID","issuer":"https://idp.example.com","scopes":"YOUR_SCOPES"}
```

In an MDM profile, that whole object is entered as one JSON string under `bootstrapOidc`; a separate `bootstrapOidc.clientId` value does not work.